Continuous in-meeting audio, low-latency server ingest and true live media streams call for `rtms` rather than chunked uploads to Zoom Scribe. That is the direction given by the partner-built Zoom plugin's Scribe skill in anthropics/knowledge-work-plugins. A project needing stronger continuity across utterances, lower overhead or stable low-latency live transcription should likewise avoid sending short microphone chunks as files. That technique, called pseudo-streaming, is acceptable only for a lightweight browser demo or a rough incremental transcript, and the skill does not consider it the preferred production design for capturing live audio.